**Writing fallback text for an unnamed refusal**

A chat interface that prints the Claude API's stated reason for each declined request will sometimes have nothing to print. Some refusals fit none of the named categories, and a retry brings back the same blanks. The interface needs wording of its own for that moment, triggered by `stop_reason` rather than by the presence of a reason. The fields that hold `null` in this case are `category` and `explanation`.